**Asking Claude about recipe steps with step-level citations (Python)**

To have Claude cite individual recipe steps, put each step in its own text block and wrap the blocks in a document, then add the question as a separate text block in the same user message:

```python
recipe = {
    "type": "document",
    "source": {
        "type": "content",
        "content": [
            {"type": "text", "text": "Step 1: Boil the water."},
            {"type": "text", "text": "Step 2: Add the pasta."},
        ],
    },
    "title": "Pasta recipe",
    "context": "A short weeknight recipe",
    "citations": {"enabled": True},
}

client = anthropic.Anthropic()
response = client.messages.create(
    model="claude-opus-5-6",
    max_tokens=1024,
    messages=[
        {
            "role": "user",
            "content": [recipe, {"type": "text", "text": "When does the pasta go in?"}],
        }
    ],
)
```

Claude does not cite from `context`. In the Anthropic Python SDK and the Claude API, this shape, with source type `content`, is a custom content document.